# Git calls from a hook that runs outside the Bash sandbox

A checkout's git settings can name programs that certain git features will start, and Claude Code hooks execute outside the Bash sandbox. The reference commit-and-push Stop hook for self-hosted environments, a Team and Enterprise public beta, therefore avoids some of those features. Its coverage is partial, so isolate sessions rather than relying only on the sandbox. In `stop-hook-nudge.sh`, every git command passes through a function that clears `core.fsmonitor` and sets `core.hooksPath` to `/dev/null`, and the script also exports `GIT_OPTIONAL_LOCKS=0`:

```sh
git() { command git -c core.fsmonitor= -c core.hooksPath=/dev/null "$@"; }
```